# Lab exercise: testing MCP authorization locally with Keycloak

**Goal.** Run an OAuth authorization server on your own machine to test an HTTP-based MCP server. MCP servers are meant to rely on an existing identity provider or authorization server product, and Keycloak fills that role here. You write no registration code in the MCP server, because registration is a matter between the client and the authorization server.

**Start Keycloak.** Its support for Client ID Metadata Documents (CIMD) and for resource indicators is experimental. One startup flag turns on both:

```text
--features=cimd,resource-indicators
```

CIMD lets a client use an HTTPS URL as its client ID. The resource indicator is the `resource` parameter through which a client names the MCP server. The flag alone is not enough: you also have to create a client policy for CIMD and put your MCP server's URL on its resource indicator allow list.

**Define a scope.** Create one such as `mcp:tools` and make it available to the connecting clients. With a product that adds a prefix to scope names, use the full name throughout. If you create several scopes, `scopes_supported` names only those required for basic use.

**Prepare a client.** A native client without a secret hosts a document like this at its `client_id` URL:

```json
{
  "client_id": "https://app.example.com/oauth/client-metadata.json",
  "client_name": "Example MCP Client",
  "redirect_uris": ["http://127.0.0.1:8090/callback"],
  "application_type": "native",
  "grant_types": ["authorization_code", "refresh_token"],
  "response_types": ["code"],
  "token_endpoint_auth_method": "none"
}
```

**Inspect the redirect.** After login, look for `iss`. An authorization server should return it in authorization responses, and returning it obliges the server to advertise `authorization_response_iss_parameter_supported` in its metadata.